Before adding a built-in capability to a Claude API agent, a developer needs to know whose machine will do the work. Running shell commands, editing files and storing context across sessions happen in the developer's harness; these are the client-side bash, text editor and memory tools. Running sandboxed code and retrieving web content happen on Anthropic infrastructure, through the server-side code execution and web search / fetch tools. Operating a graphical interface can happen in either place, since computer use is available client-side or server-side.